The Evaluation tier is a Claude API usage tier on which new organizations, and organizations with limited usage history, may start. Its limits sit below the standard published limits while the account establishes a history. Anthropic uses these starting limits as part of its prevention of fraud and abuse. They rise automatically as the organization accumulates usage history.